Scoping a customer-managed encryption key (CMEK) to one Anthropic Workspace's encryption compartment happens automatically on GCP and Azure, where Anthropic enforces the binding and nothing has to be added to the key configuration. AWS KMS works differently: when the key isn't bound to a user profile, its key-policy condition should reference the compartment's identifier. The Anthropic Terraform provider supplies that identifier as the `compartment_id` attribute of the `anthropic_beta_workspace` data source.